**MCP tool name format**

Tool names in the Model Context Protocol (MCP) have a specified format, and a name can be validated against it. The format sets an expectation for clients: when a tool name conforms to it, an MCP client should not fail that name in validation. This guidance appears among the best practices for the Ruby client in the "Build an MCP client" tutorial.